**Data inventory: what exists after someone attests in Security posture**

An attestation is a person's recorded statement about a control on the Security posture page in claude.ai Organization settings. This inventory lists the records connected with one, entry by entry.

**Entry 1: the stored attestation**
- *Contents:* the control's latest attestation and any comment saved alongside it.
- *Held by:* Anthropic.
- *Note:* customer-managed encryption keys, zero data retention for Claude Code, and a HIPAA-ready Enterprise plan do not prevent this storage.
- *Compliance API exposure of the comment:* none, in either the feed or the endpoint.

**Entry 2: the Activity Feed activity**
- *Contents, when a person caused it:* user ID, email address at the time, and the request's IP address and user agent. These are personal data.
- *Readable by:* any key that covers the organization and has `read:compliance_activities` or `read:org_audit`.
- *After the person leaves or their account is deleted:* still readable.
- *Retention:* 6 years, as for Activity Feed activities generally.
- *After the organization is deleted:* the activities stay in the feed, but the deleted organization's own keys no longer work.

**Entry 3: `attested_by` in the results endpoint**
- *Contents:* the user ID of the attester, also personal data, in the cases where the endpoint returns the field.
- *Readable by:* a key with both `read:compliance_org_data` and `read:compliance_user_data`, or with `read:org_audit`.
- *Reach:* includes attestations that predate your access.

**Entry 4: your own copies**
- *Contents:* whatever your tools collected from entries 2 and 3.
- *Lifetime:* they outlast the attester's membership in the organization, so tell attesters before collecting.